**A late tool result raised `BadRequestError`**

*Someone took a while to approve a custom tool call, and then sending the result crashed my Python loop. What happened?*

Claude Managed Agents (beta) can refuse a late result. Wrap the code that answers an `agent.custom_tool_use` event so that the loop survives. Here `call_tool` is your own function, and the call has already been allowed:

```python
try:
    result = call_tool(event.name, event.input)
    client.beta.sessions.events.send(session_id, events=[{
        "type": "user.custom_tool_result",
        "custom_tool_use_id": event.id,
        "content": [{"type": "text", "text": result}],
    }])
except anthropic.BadRequestError as error:
    print(f"Answer to {event.name} refused: {error.message}")
```

Handling one call at a time has two side effects. Other calls wait during an approval. The call can also close in that time, for example after an interrupt or when the server archives its thread, and such a client still runs the tool.